Marta maintains an insurance claims assistant and wants to join two specialist agents. Before touching the code, she needs to know whether her tests cover the sequences those agents run in.

Step 2 of Anthropic's single-agent-loop-kit, "Merge two subagents", tells Claude to check this first by running a coverage script for both agents in the pair:

```bash
python3 <skill folder>/scripts/chain_coverage.py <traces file> .claude/hillclimb/<flow> baseline --exclude <router> --agent <name>
```

She runs it twice, once with each agent's name after `--agent`, and leaves the router out with `--exclude`. The script lists chains, meaning sequences of agents that run on one request. Every chain it lists needs a baseline task that runs the whole chain and grades its end, as the kit's step 1 describes. Without such a task, the eval cannot see what the merge does to that chain.